**The "not configured" status in Claude Code's `/mcp`**

`/mcp` is the Claude Code command that shows MCP (Model Context Protocol) servers and their state. In Claude Code 2.1.208, released July 14, 2026, it changed how it displayed a server whose configuration had an empty URL. Such a server appeared as "not configured", where earlier versions had shown a config error for it.